The Deprecated Method Replacements table in the Zoom plugin's SDK Upgrade Guide has three rows. `ZoomMtg.init()` is replaced by `client.init()` in Web SDK 3.x. A lone `startVideo()` becomes `startVideo()` plus `renderVideo()` in Video SDK 1.8+. `getMeetingUUID()` gives way to using the webhook payload in Meeting SDK 2.x. The guide is a reference file in the partner-built Zoom plugin in Anthropic's knowledge-work-plugins repository.